**Does inference for Claude in Amazon Bedrock run at AWS or at Anthropic?**

*I'm drawing an architecture overview and can't tell whose infrastructure serves the requests, or whether we'd need a new request format.*

It runs on AWS-managed infrastructure. Claude in Amazon Bedrock, served on the `bedrock-mantle` endpoint, has zero operator access, meaning that Anthropic personnel have no access to the inference infrastructure. That makes it a fit for sensitive applications built entirely inside the AWS security boundary.

A new request format isn't needed: the service uses the same Messages API shape as the Claude API. Don't confuse it with Claude Platform on AWS, which is a separate alternative that Anthropic operates.